Andile Das consults for clients who reach Claude in different ways, and he wants one cleanup function that deletes a skill no matter where a client is hosted. He needs to know what stays the same and what changes.

Anthropic gives Delete Skill examples (beta API reference) for four platforms. Each one sends `DELETE` to a URL ending in `/v1/skills/{skill_id}` with `anthropic-version: 2026-10-21`. The host and credentials differ:

- Claude API: `api.anthropic.com`, with `Authorization: Bearer` and an API key.
- Claude Platform on AWS: `aws-external-anthropic.$AWS_REGION.api.aws`, with SigV4 signing, a session token and `anthropic-workspace-id`.
- Google Cloud (Anthropic managed): `claude.googleapis.com`, with project and workspace in the URL and a gcloud access token.
- Microsoft Foundry: `$ANTHROPIC_FOUNDRY_RESOURCE.services.ai.azure.com/anthropic`, with an `api-key` header.

Andile keeps the method and path ending shared and swaps the base URL and authentication per client.